Where a key was created determines whether the Claude Platform on AWS endpoint accepts it. First-party keys from the standard Claude Console at platform.claude.com won't work there, so an application moving to this platform cannot reuse them. The Claude Console neither issues nor manages keys for it. A usable key is made in the AWS Console by opening **Claude Platform on AWS → API keys** and clicking **Generate a key**.